**Blocking work inside async Claude API callbacks in Java**

A callback that queries a database occupies a thread while it waits, and the Anthropic Java SDK runs such callbacks on at most 64 threads by default. To avoid exhausting them, supply a different executor. On Java 21 or later, `Executors.newVirtualThreadPerTaskExecutor()` provides virtual threads; older Java versions use a cached thread pool. Either one goes to `completionExecutor`, a builder method in the latest SDK version. For Java before 21:

```java
AnthropicClientAsync client = AnthropicOkHttpClientAsync.builder()
    .fromEnv()
    .completionExecutor(Executors.newCachedThreadPool())
    .build();
```